For the model to receive a list of the skills in a session's sandbox skill folder, one tool has to be enabled on the session's agent in Claude Managed Agents on Amazon Bedrock. What the agents in that agent's `multiagent` roster have set for the tool does not count toward the list. The session agent's settings alone matter, and they carry over to each agent in the roster. That tool is `bash`.